Every deploy of a bike-rental kiosk assistant begins with a home-made probe. The script sends a throwaway Claude API request for each thinking setting and records which ones fail on the chosen model. The probe is slow, and it discovers support only by collecting errors.

The Models API answers the question directly. Each model's entry has a `capabilities.thinking.types` field, which shows the thinking type values that the model accepts. The developer can drop the probe, read that field for the model being deployed, and compare it with the `thinking.type` value in the kiosk's requests.

The same lookup is useful during debugging. When a thinking configuration fails on a Claude model, `capabilities.thinking.types` tells you whether that model takes the value you sent.